**I'm the admin for our organization and I've been clicking around trying to find where to make one of our GitHub repositories read-only for Claude Tag. I assumed it would be something I set inside the Slack channel itself. Am I looking in the wrong place?**

The setting that Anthropic describes is in your organization settings. Go to Organization settings > Claude Tag > Claude's access, and choose Read-only for the repository you have in mind. Once that is selected, people in Slack can ask Claude about that repository, and Claude can't push changes or open pull requests there unless another grant allows it. Anthropic added this option on December 7, 2026, for Team and Enterprise plans.